**The `"unavailable"` cache miss reason in the beta Messages API**

A `diagnostics.cache_miss_reason` with `type` `"unavailable"` (the `BetaCacheMissUnavailable` object) tells a caller of Claude's beta Messages API that the API can't give a diagnosis for the prompt cache miss. The request itself was processed normally. One included case is a request whose `model`, `system`, and `tools` match the previous request's while other prompt-affecting parameters, such as `thinking` or `tool_choice`, differ.

```json
{"diagnostics": {"cache_miss_reason": {"type": "unavailable"}}}
```